**I assumed definition-heavy moderation prompts need a big Claude model and a large token limit. What does Anthropic's own Python example use?**

It uses a Haiku model, `claude-haiku-4-5-20251001`, chosen for lower costs, with `max_tokens=200`. In `moderate_message_with_definitions`, the whole prompt (message, categories, definitions and JSON instructions) goes in one user message. Below, `client` is your Claude Python SDK client and `assessment_prompt` is that prompt:

```python
import json

response = client.messages.create(
    model="claude-haiku-4-5-20251001",
    max_tokens=200,
    messages=[{"role": "user", "content": assessment_prompt}],
)

text_block = next(block for block in response.content if block.type == "text")
assessment = json.loads(text_block.text)
```

The `next(...)` call picks the first block in `response.content` whose type is `"text"`, and `json.loads` turns its text into a dictionary holding the verdict.